**How does the MCP tunnel proxy get from a full hostname like `echo.abcd1234.tunnel.anthropic.com` to my `echo` route?**

It relies on the `tunnel_domain` field in `config/mcp-proxy.yaml`. For MCP tunnels on Claude Platform (research preview), the proxy takes the incoming hostname, strips the `tunnel_domain` suffix, and looks up the subdomain that remains in `routes`. With the config below, that hostname reduces to `echo`, which maps to `http://hello-mcp:9000`:

```yaml
tunnel_domain: abcd1234.tunnel.anthropic.com
routes:
  echo: http://hello-mcp:9000
```

The field is required in both Docker Compose installs, with and without programmatic access. Use your own tunnel's domain: the setup component writes it to `data/tunnel-domain` in the programmatic flow, and the manual flow copies it from the tunnel detail page in the Claude Console.